**Q: I named a new public class with `ApiKey` in it for anthropic-sdk-python. That's ordinary PascalCase, so review should pass it, shouldn't it?**

Probably not. REVIEW.md in anthropics/anthropic-sdk-python reports as Important a new hand-written public name, parameter or option with a word in the wrong case. For PascalCase and camelCase it gives two rules:

- An initialism (an abbreviation made of first letters, such as API) must be in capitals, as in `APIKey` and `UserID`, unless it starts a camelCase name.
- A product name that isn't an initialism must keep its capitals, as in `GitLab`.

Your name should therefore use `APIKey`. The casing is not flagged when the name overrides or implements an existing one, or when it is the same option on another client.